An agent in Claude Managed Agents may fetch web pages and still show a fetch count of 0 in its session's usage snapshot. That result is expected, since web fetch is not metered and the counter is informational only, currently fixed at 0. The counter is named `web_fetch_requests`, and it sits beside `web_search_requests` in the `server_tool_use` counts of the `session.usage` event.